# Glossary for a Claude Opus 5.6 Migration

These terms come up when Claude API code moves from Claude Opus 5.5 to Claude Opus 5.6.

**"Bound to a different conversation."** This is the 400 error that the Messages API returns by default on Claude Opus 5.6 when a thinking block is sent back after the system prompt, tools or messages ahead of it were altered. Omitting an empty thinking block from the history can also cause it. Claude Opus 5.5 might accept the identical request.

**Linked account.** Thinking blocks from Claude Opus 5.6 work only in the account that produced them or in one linked to it, and the API drops them anywhere else. On the Claude API, an account means an organization. The API likewise drops the blocks from requests to other models. Continue each conversation where it began and always send the whole history.

**`schema_enforcement_failed`.** Claude Opus 5.6 can report this stop reason in the rare case that a structured outputs or strict tool use response fails to match the schema. Claude Opus 5.5 never returns it, and Amazon Bedrock returns an error in its place. Read the stop reason before parsing JSON or running a strict tool call.

**Empty `thinking_delta`.** The API streams this event about once a second while Claude Opus 5.6 thinks. A client with an idle timeout should restart its timer on any event, this one included.

**Compaction.** This beta feature produces a summary, and Claude Opus 5.6 writes a longer one than Claude Opus 5.5. If `max_tokens` (`maxTokens` in Java and PHP, `MaxTokens` in C# and Go) is low, the summary can be truncated or absent, so set the value with room for it.